**Keeping a skill matchable when there are many**

In a Claude Code session with a large number of skills, Claude may see a skill's name with no description attached. Every name loads, while some descriptions are dropped completely, and the keywords that signal relevance can disappear with them. The authoring advice is to keep each skill's description brief and put request-style wording first, for example "writing or modifying tests in `packages/api/`". That text goes in the `description` frontmatter field of `SKILL.md`.